An operator of a translation-memory agent tried a ping between two sandboxes, got an error message and took it as proof that pings can't pass. An error of that kind proves nothing.

For self-hosted Claude Managed Agents on Kubernetes, the test matters because some network plugins let pings bypass network policies. Start by listing the sandbox pods with their addresses:

```bash
kubectl -n cma get pods -l anthropic.com/role=sandbox -o wide
```

Choose two running pods in which no session has run a command. If there aren't two, start two sessions of an agent that has no tools, and send a message to each. Then ping the second pod from the first:

```bash
kubectl -n cma exec <first-pod-name> -c worker -- ping -c 2 -W 2 <second-pod-address>
```

Pings are blocked only when the output reports `100% packet loss`. For any other error, fix its cause and run the test again. An answer means that the nodes need rules to drop pings.